Claude Models on Google Cloud (Anthropic managed) splits encryption key setup between Terraform and the Claude Console. When the Anthropic Terraform provider's provider block uses this platform, grant Anthropic access to the key and apply the `anthropic_external_key` resource. After that apply, go to the Claude Console, verify the key there, and attach it to the workspace there as well.